**Choosing which apps to optimize first**

A platform architect at a logistics company oversees several applications that call Claude on Amazon Bedrock. With time to tune only a few, she wants to know which kinds are likely to get faster and cheaper.

Prompt caching lets Claude reuse work done on content from previous requests, and three kinds of application typically benefit: chatbots, document analysis tools, and any system that maintains conversation context. Each makes multiple requests with overlapping content in a short timeframe, which suits a cache that lives for 5 minutes.

She shortlists the driver-support chatbot, a tool that answers questions about freight agreements, and a planning assistant that carries earlier turns forward. In each, the initial request writes to the cache and follow-ups with the same content can read from it. Applications that never resend content stay off her list.